Continuity when a staff member changes roles or takes leave depends on knowledge not resting with that one person. One nonprofit addressed this by encoding its operational procedures, brand standards and organizational knowledge in custom Claude skills, more than 20 in total. Its case study describes the knowledge as now being accessible, consistent and documented. The nonprofit behind these skills is YMCA South Australia.